**Q: What's the exact JSON for cancelling a request in MCP? Can I skip `params`?**

You can't, because `params` is required. In the Model Context Protocol (MCP) schema, version 2026-07-28, a `CancelledNotification` has three fields: `jsonrpc: "2.0"`, `method: "notifications/cancelled"`, and `params` of type `CancelledNotificationParams`.

```json
{
  "jsonrpc": "2.0",
  "method": "notifications/cancelled",
  "params": {
    "requestId": "123",
    "reason": "User requested cancellation"
  }
}
```

Inside `params`, `requestId` is the ID of the request to cancel. The `reason` string is optional and MAY be logged or presented to the user. The message has no top-level `id`, as it is a JSON-RPC notification, which does not expect a response.